Suppose your agent framework already labels each incoming job as coding or lookup. That label can decide which advisor prompt a Claude Haiku 4.5 executor receives when it uses the Claude API's advisor tool (beta) to consult a stronger model. Without such a signal, a workload combining code with substantial retrieval should stay on the standard suggested timing and advice blocks. Jobs that are mostly coding or writing are the ones that call for swapping both standard blocks out for Anthropic's alternative system prompt for Haiku on coding workloads.